**Which property in the tool definition turns on async?**

*I can't find an "async" flag for tools on the Claude Messages API. How do I mark one?*

No such flag exists, and the tool's definition stays the same. A call becomes async when your application answers it with a running result, which is a `tool_result` block with `status: "running"`, and sends the real outcome later:

```json
{ "type": "tool_result", "tool_use_id": "toolu_01", "content": "Started job 12.", "status": "running" }
```

The condition is on the tool: it must be a custom tool that the request defines. A call whose tool the request no longer defines can't be async. You also need the wait tool, `{ "type": "wait_20261101", "name": "wait" }`, in `tools`, and Claude Opus 4.8 or a newer model.